**Once a workspace is set up for Enterprise Frontier Safeguards, everything we do in it is covered, including Files API uploads and batches. Correct?**

Only partly. Enterprise Frontier Safeguards (EFS, in beta), a form of Zero Data Retention, covers requests to the Messages API in a workspace configured for it, whichever model the request targets.

Outside its scope is data that Claude Platform features store for their own use. Examples include code execution containers, Files API uploads, Batch API results, and Claude Managed Agents sessions. The exclusion applies even when the feature is used within a Messages API request. A request that uses code execution is one such case: EFS doesn't cover the container's data.